Keeping credentials out of the code while building complex authentication is something Anthropic says its terminal tool can do for OAuth2 flows, JWT validation and API key rotation. Suggested implementations can rely on environment variables and follow the secret management approach already in place. One sample request is "Create rotating API key system for Twilio with monitoring." The tool is Claude Code, as described in "How to integrate APIs seamlessly" on October 27, 2025.